**File IDs from our database are refused**

*Question:* We save Compliance API file IDs in a table and fetch the files later. The routing is correct, with `generated_files` IDs going to the generated-file endpoints, yet a few return a format error. Were those files removed?

*Answer:* This error concerns the shape of the ID. If a Claude Compliance API request already targets the right endpoint and still returns a 400 `invalid_request_error` reading `Invalid claude_file_id format` (from `/v1/compliance/apps/chats/files/*`) or `Invalid claude_gen_file_id format` (from `/v1/compliance/apps/chats/generated-files/*`), the ID was truncated or altered.

Copy the ID again from the response that originally returned it, then resend. It's also worth comparing that value with your stored copy to see where the change happened. Retrying with the damaged ID will keep failing.